Daniel builds a JavaScript checkout widget and runs his tests constantly. He wants Claude Code to stop asking before test runs, yet he still wants to be asked about other shell commands.

A hook's matcher, the pattern that filters which tools trigger it, can include arguments for finer control. Anthropic's December 11, 2025 hooks article demonstrates this with a PermissionRequest hook, which fires before a permission dialog appears:

```json
{
  "hooks": {
    "PermissionRequest": [
      {
        "matcher": "Bash(npm test*)",
        "hooks": [
          {
            "type": "command",
            "command": "/path/to/validate-test-command.sh"
          }
        ]
      }
    ]
  }
}
```

The matcher `"Bash(npm test*)"` names the Bash tool together with an argument pattern. The article says this example auto-approves any Bash command starting with npm test, which narrows the hook to the commands Daniel cares about instead of the whole Bash tool.